To find a bill or payment by who the vendor is, how much it was for, what status it has, or when it is dated, a user can ask Claude and get the matches back as cards shown directly in the conversation. Totals for a period that the user picks are available too. These lookups come from the Melio plugin on the Claude marketplace, which connects a Melio account to Claude.